Seven meeting states are handled in the Windows Meeting SDK listener example from the Zoom plugin in `anthropics/knowledge-work-plugins`: idle, connecting, waiting for host, in meeting, disconnecting, ended and failed. Their `MeetingStatus` values are:

```cpp
MEETING_STATUS_IDLE
MEETING_STATUS_CONNECTING
MEETING_STATUS_WAITINGFORHOST
MEETING_STATUS_INMEETING
MEETING_STATUS_DISCONNECTING
MEETING_STATUS_ENDED
MEETING_STATUS_FAILED
```

Each state gets a logged message, and a failed meeting also has its error code written to `std::cerr`, taken from the integer argument `iResult`. All of this happens in a single `switch` inside the `onMeetingStatusChanged(MeetingStatus status, int iResult)` callback.